ListEvents, SendEvents and StreamEvents are the three event operations on a session in the Claude Managed Agents beta.

```
GET  /v1/sessions/{session_id}/events           ListEvents
POST /v1/sessions/{session_id}/events           SendEvents
GET  /v1/sessions/{session_id}/events/stream    StreamEvents
```

ListEvents is for polling and returns paginated results. SendEvents delivers events, such as a user message or a tool result, to the session. StreamEvents streams events via SSE (server-sent events). Python and TypeScript name them `client.beta.sessions.events.list`, `send` and `stream`; Go uses `client.Beta.Sessions.Events.List`, `Send` and `StreamEvents`, not `Stream`.